A finance analyst, a product engineer and an operations engineer may each want Claude API usage at a different resolution. The analyst's monthly or weekly report fits daily buckets, written `1d`. The product engineer, who is looking for daily patterns, takes hourly buckets, written `1h`. The operations engineer doing minute-level analysis uses `1m`. All three values go in `bucket_width` on `/v1/organizations/usage_report/messages`, the usage endpoint that Claude Console organizations reach through the legacy Usage and Cost API.